**Why thinking blocks vanish from a stored transcript**

An evaluation harness loads saved Claude Fable 5.2 transcripts, resends them under its own account, and finds the earlier `thinking` blocks dropped. The Claude API discards Claude Fable 5.2 thinking that came from a different account. To avoid the loss, track which account generated each transcript and route the replay accordingly. Two choices work: the producing account itself, or an account linked to it.